**What does a failed advisor result look like in JSON?**

*Writing a response parser, and I need the exact field that separates advice from failure.*

Check `content.type` on the result block. In the Claude Messages API, the advisor tool (beta header `advisor-tool-2026-03-01`) lets an executor model consult a stronger advisor model, and each outcome arrives as an `advisor_tool_result` block. The outer `type` stays the same whether the call worked or not. A failure looks like this:

```json
{
  "type": "advisor_tool_result",
  "tool_use_id": "srvtoolu_abc123",
  "content": {
    "type": "advisor_tool_result_error",
    "error_code": "overloaded"
  }
}
```

A `content.type` of `advisor_tool_result_error` marks the failure, and `error_code` states the reason. Successful calls instead carry `advisor_result` (plaintext advice) or `advisor_redacted_result` (encrypted advice), so your parser has three inner types to branch on.